**Agent SDK runtime versus Messages API runtime in commerce-agents**

The shopping agent in Anthropic's `anthropics/commerce-agents` repository has a Messages API runtime (`runtime-messages-api`) and a Claude Agent SDK runtime (`shopping_agent_sdk`, in `shopping-agent/runtime-agent-sdk`). Both use one static prompt, one set of skills, the same tool contracts and the same executor. In the SDK version, the SDK takes charge of the loop, caching and skill loading, and the package adds a console. The table lists several of the places where `shopping_agent_sdk` departs from the Messages API runtime.

| Area | Behavior in `shopping_agent_sdk` |
|---|---|
| UI delivery | Presentation payloads are gathered on the toolset and come back in `result.ui` once the turn is over. Partial cards are not streamed. |
| Shopper context | There is no Session context block. The `get_preferences` result carries the profile, saved memory and cart, and two tool descriptions are adapted to say so. |
| Grounding on earlier models | The host does it: `run_turn` performs the reads that the grounding rules call for and appends their results to the message. The terms rule remains a prompt rule. |
| Closing a turn | On an earlier model, a post-tool-batch hook ends the turn on its chips. With an older CLI, the model writes a closing line instead. |
| Memory extraction | It is not applied; the host calls `toolset.memory`. |
| `thinking_mode` | It is not applied; the effort is passed as `options.effort`. |
| `enable_web_search` | It is not applied; the host adds the CLI's web tool. |

In the table, `run_turn` is the package function that sends a message and collects the result, the toolset is the object returned with the options by `make_options`, and the CLI is the Claude Code CLI that the SDK starts.